**`external_storage_in_use` and the two branches after it**

`external_storage_in_use`, with a 400 status, answers the first Claude Admin API delete of a `draining` Amazon S3 bucket's External Storage (Anthropic's record of the bucket) under Enterprise Frontier Safeguards (EFS, beta). Get the External Storage and read `status.removal_started`:

- `false`: the error's message says what to do.
- `true`: the removal can't be undone. Resend the delete every few minutes until it succeeds, which can take about 30 minutes. Contact your Anthropic account team if it's still refused after an hour.